**I exported an admin token from the `ant` CLI into `ANTHROPIC_AUTH_TOKEN`, but my calls still seem to use my API key. Shouldn't the token win?**

It's the other way round. As long as `ANTHROPIC_API_KEY` is set, both the Anthropic SDK and the `ant` CLI use the key and not the token. Unset the key in your admin shell. Assuming you signed in with `ant auth login --profile admin --admin`:

```bash
unset ANTHROPIC_API_KEY
export ANTHROPIC_AUTH_TOKEN=$(ant auth print-credentials \
  --profile admin --access-token)
```

From then on, the SDK and the CLI send the exported token with every call made in that shell. Which profile (stored sign-in) is active makes no difference there.